**Q: I'm new to administering this. What role and account setup do I need before I can manage Claude Code from the Enterprise Admin Console?**

Three organization-level conditions apply:

- You must be an Owner or Primary Owner of the organization.
- Your developers must be members of the organization, like your Claude Desktop users.
- The **Connection** page under **Organization settings > Desktop 3P** must be saved. This page names the provider or gateway that receives model requests.

The provider choice has two exclusions. Managing Claude Code in the terminal and in VS Code from the console needs a provider other than Claude Platform on AWS or Claude Models on Google Cloud (Anthropic managed). Developers' computers have their own requirements too, including Claude Code 2.1.336 or later.